**Q: We've used context editing on our long-running Claude agents for a while. Anything to watch for now that we're adding the advisor tool?**

Two things. The advisor tool (beta, `advisor_20260301`) lets your executor model consult a stronger advisor model that reads the transcript, and two context editing strategies interact with it.

First, `clear_tool_uses` isn't fully compatible with the advisor's tool blocks.

Second, `clear_thinking` affects advisor-side prompt caching, which you enable with `caching` on the advisor tool definition. Any `keep` value other than `"all"` shifts the transcript quoted to the advisor on each turn, and the advisor's cache misses as a result. You pay more, but the advice is just as good. Setting `keep: "all"` keeps that cache stable.